# Evidence and specificity in the skill-creator analyzer

The analyzer agent of Anthropic's skill-creator plugin, described in `agents/analyzer.md` in `anthropics/claude-plugins-official`, sets standards of evidence for both kinds of result that it studies: blind comparisons between two skills' outputs, and benchmarks made of many runs.

For a blind comparison, the Post-hoc Analyzer's guidelines direct Claude to quote from the skills and transcripts, and they treat the bare remark "instructions were unclear" as insufficient. Suggestions must be concrete changes rather than vague advice, and they aim at improving the losing skill, not at criticizing the agent. Claude is also asked to consider causation, meaning whether a weakness in the skill really produced the worse output or was incidental to it. Suggestions are ranked by how likely each change was to have altered the outcome, and each is checked for generalization, which is the question of whether it would help on other evals too. Throughout, the instruction is to stay objective: "Analyze what happened, don't editorialize".

Benchmark notes follow a parallel standard. Each note states a specific observation, rests on the data instead of speculation, and helps the user see something that the aggregate metrics do not show. The guidelines further ask Claude to name the evals, expectations or runs in question and to supply context for interpreting the numbers.

The readings of expectation patterns are worded with similar care. An expectation that always passes in both the `with_skill` and `without_skill` configurations "may not differentiate skill value". One that always fails in both "may be broken or beyond capability". A highly variable expectation points to flakiness or non-deterministic behavior.